"Reply with JSON only" appears three times in the prompt behind a job-board importer. Its developer also wrote regular expressions to trim stray text around the braces before saving each posting's title, location and salary range to the database.

Structured outputs on Claude Platform addresses this directly. The feature makes Claude's response follow a JSON schema that the developer gives, where a JSON schema is a description of the fields and types that the data should have.

For the importer, she writes a schema describing the title, location and salary range, and provides it when asking Claude to process a posting. The shape then comes from the schema she supplied, and it is the shape her database code reads. The repeated pleading in the prompt and the trimming code were home-made attempts at the same result.